**Skills are switched off for me in Claude. Does that mean I have no way to repeat the launch design process I worked out?**

There is a fallback. Keep the first message you sent, the one that produced the launch design, and reuse it when you need another design. Normally a marketer would ask Claude to save the process as a skill, meaning a written set of steps that Claude can run again by name, such as /launch-design-process. When skills are off for you, the saved first message takes that role. Store it somewhere you can find it, and change the formats and file names in it to match the launch you're working on.